**Are small deletes exempt from the delete scope?**

*I get why removing an entire project needs extra permission. But surely a single text document can be removed with our read key?*

There is no exemption by size. Delete chat, Delete file, Delete project document, and Delete project in the Claude Enterprise Compliance API all require `delete:compliance_user_data`. A Compliance Access Key (`sk-ant-api01-...`, created in claude.ai) that carries only `read:compliance_user_data` can retrieve content but can't call any of the four. The delete scope is granted separately from the read scope when the key is created, so ask for it at that point. Switching to an Admin API key (`sk-ant-admin01-...`) won't help: the chat, file, project, and attachment endpoints answer those keys with 403 Forbidden.